Plot geometry goes to emem.dev to be measured, and a newly set farm boundary overwrites the one that was there before. Both behaviors are disclosed in the Claude marketplace listing of a plugin for the EU Deforestation Regulation, among its warnings about tools that do more than read. The geometry is sent by the plot and farm tools of that plugin, whose name is EUDR compliance.